**Giving Claude the whole history along with a tool result**

So that Claude has the full history when tool output arrives, the second Claude API request replays what came before. It repeats the first request's `tools` and `tool_choice`, and it includes Claude's earlier `response.content` under the `assistant` role, between the user's opening message and the `tool_result` message. These three entries form the `messages` argument. In Python, `response` is the first reply, `tool_use` the call inside it and `result` the output dict:

```python
messages = [
    {"role": "user", "content": "Schedule a sync on March 30, 2026 at 10am."},
    {"role": "assistant", "content": response.content},
    {"role": "user", "content": [{
        "type": "tool_result",
        "tool_use_id": tool_use.id,
        "content": json.dumps(result),
    }]},
]
```